Before adding anything new to Claude, Priya, who manages a small touring string quartet, likes to check exactly what a plugin can do. Her group needs air travel between concert cities and rooms for four musicians each night, and she wants to know whether one travel plugin covers both needs or only one of them.

The eDreams plugin in the Claude marketplace lists two tools, the named actions that it provides:

- `search_flights`
- `search_hotels`

The first matches the quartet's need for flights, and the second matches their need for lodging, which fits the plugin's stated purpose of finding flights and hotels. These two are the only tools on the eDreams listing, and both are searches. Priya can use eDreams to look up and compare flights and hotel rooms for the tour through conversation.